Suppose a company you already serve with zero data retention (ZDR) on Claude Platform is missing from the newest version of Anthropic's eligibility list. Removal from the list doesn't cost them their status, so long as they qualified when you first served them with ZDR and Anthropic hasn't told you otherwise. For Claude Opus 5.6, the moment that counts is your first ZDR service to them on or after February 1, 2027. Under these conditions the end customer keeps ZDR eligibility.